An academic writing tutor wants to show her workshop what they would actually get from handing Claude a pile of readings and asking who disagrees with whom.

A Claude Academy example illustrates it. A grad student who had read twenty papers on AI in K-12 had lost the thread and asked Claude to map the agreements and disagreements. Claude drew an inline argument map with five clusters: AI literacy, AI-powered pedagogy, Student agency, Assessment & analytics, and Critical & equity. Tension lines connected the clusters where camps disagreed. An expanded panel for AI-powered pedagogy listed its core claim, key voices, what they agree on, and blind spots.

Her students can do the same by attaching papers or a consolidated notes file and asking Claude to map the camps, then checking Claude's reading against their own.